Grace runs an editorial desk and has just learned that a model passed 60% of her fact-checking exercises. Her editor asks whether that is good, and she has no answer.

The missing piece is what the eval-audit-and-sweep skill's audit checklist, in Anthropic's cwc-workshops repository, calls a human baseline: the score that a competent person gets on the same task set. The checklist has Claude ask whether anyone has measured it. Without that anchor, it is hard to say whether 60% is impressive or embarrassing. It is equally hard to say whether the remaining 40% reflects limitations of the model or ambiguity in the tasks themselves. Grace's next question is therefore whether a capable member of her staff has ever been scored on these exercises.